Files and message batch results in an Enterprise Frontier Safeguards (EFS) customer's linked workspace on Claude Platform have to be handled early when a platform prepares to delete the user profile: needed items get downloaded, and items that must be erased get deleted. A later, irreversible step leaves them in place but out of reach for download or deletion. That step, which also detaches the bucket and halts requests with a possible lag, is archiving the workspace.